**One shared HTTP session handles all our Anthropic traffic, both Messages calls and Admin API calls, and the workspace header is set as a session default. Any problem with that?**

Yes. The Admin API refuses `anthropic-workspace-id`, so a session-wide default puts the header on requests that must not have it.

Removing it everywhere is not the fix if your API key is scoped to the whole organization. With such a key, the Claude API requires `anthropic-workspace-id: wrkspc_...`, where the value is a workspace ID, on requests like those to `/v1/messages`.

Decide per request instead. With an organization-scoped key, a Messages call includes this line and an Admin API call omits it:

```bash
-H "anthropic-workspace-id: wrkspc_..."
```

Either attach the header only on the non-Admin path or strip it before each Admin API request goes out.